Five parameters with five values each produce 3,125 combinations, and a live CAD connection finds 3,000 low-value variants no harder to generate than 30 good ones. Stopping such a runaway job has to happen before the batch starts. The engineer therefore agrees to the parameters, the ranges and the variant count first, and nothing is generated without that confirmation. Anthropic's Claude for Manufacturing plugin builds this approval gate into its design-space-explore skill, which regards it as the one real opportunity for prevention.